# Control Inventory: What Each Web Fetch Safeguard Does and Where It Stops

Claude's web fetch tool retrieves webpages and PDFs from URLs in the conversation. Data exfiltration, meaning data leaving through a request that Claude makes, becomes a risk when untrusted input and sensitive data are processed together. The tool therefore belongs only in trusted environments or in work with non-sensitive data. Where exfiltration is a concern, four controls are available.

| Control | What it acts on | Point to remember |
|---|---|---|
| Disabling web fetch | The whole tool | Claude can no longer retrieve pages with it |
| `max_uses` | The number of fetches in a turn | A turn resumed with a resumption token under Resumable Messages (beta) can exceed it |
| `allowed_domains` | Where fetches may go | The list should name known safe domains |
| `url_sources` | Where fetchable URLs may come from | It can stop client-side tool results from counting as a source |

The three parameters address different dimensions, namely quantity, destination and origin. Take an application whose client tool, a tool the application runs itself, returns text written by outsiders. `url_sources` can keep links in that text from counting as a source of fetchable URLs. `allowed_domains` confines the remaining fetches to sites the developer trusts, and `max_uses` bounds how many occur per turn.

A separate point concerns the website at the other end of a permitted fetch. Web fetch is Zero Data Retention eligible, with restrictions for Covered Models and for versions that use dynamic filtering (`web_fetch_20260209` and later). Publishers might nonetheless keep request data, such as fetched URLs and request metadata, under their own policies. The content that was fetched comes back in the API response.